Two siblings compared notes the weekend after Dec 18, 2026. Dana, a real estate agent in Ohio on Claude's Pro plan, had read that Claude could now remember site sign-ins, yet she saw no such option. Her brother, living abroad, asked whether he would get it too.

The feature they meant is saved logins for Claude's browser tasks, which lets Claude's cloud browser sign in to a site with a login saved earlier. As Anthropic announced it on Dec 18, 2026, saved logins were in beta and rolling out gradually on Pro, Max, and Ultra plans in the US.

Dana's plan and country were both on that list, and a gradual rollout meant it might simply not have reached her account yet. Her brother was outside the announced rollout, which named the US. The option for Dana to watch for is Save for next time, selected when signing in during a browser task.